Several of Amara's Claude Code plugins have disappeared, and she can't recall exactly which ones she had for her data-cleaning work. `claude plugin list` shows the note `installed_plugins.json could not be read and was rebuilt`. She considers waiting to see whether Claude Code restores them itself.

Waiting won't bring them back. The note gives the path of a kept file, `installed_plugins.unreadable.<date>.<hash>.kept`, and Claude Code never reads that file back. Recovery is manual: she opens the `.kept` file, sees what the old `installed_plugins.json` recorded, and reinstalls each missing plugin from her shell:

```shell
claude plugin install <name>@<marketplace>
```

`<marketplace>` is the catalog the plugin comes from. The kept file isn't permanent, since it ages out on the schedule set by Claude Code's `cleanupPeriodDays` setting, so she should look at it before then.